The formatting notes of the Corporate Development (Corp Dev) template in the S&P Global tear-sheet skill address two financial parts of a target profile. The Financial Summary should show R&D and FCF conversion, meaning free cash flow divided by EBITDA, prominently. Valuation Context with peer comps, a table comparing the target's multiples with those of peer companies, is required for public companies and must not be cut before the Ownership Snapshot.